**I've done plenty of video work, so I'm assuming raw frames from the Zoom Meeting SDK on Linux have row strides that I need to account for. True?**

Not according to the Linux reference in the partner-built Zoom plugin (anthropics/knowledge-work-plugins). It describes the raw video as YUV420 (I420) in a contiguous planar format with no strides, so plane sizes follow directly from the frame dimensions. The Y plane takes `width * height` bytes. The U plane takes `(width/2) * (height/2)` bytes, and the V plane is the same size as U. Added together, the total is `width * height * 1.5` bytes.

For a 640x360 frame, that works out to 230,400 bytes of Y, 57,600 bytes each of U and V, and 345,600 bytes overall.